Victor manages a small agency and keeps a shared board of work in progress. When Claude Code breaks a big job into separate to-do items, he reads through the session and copies each one onto the board by hand. He would like a script to run the moment an item is added.

The `TaskCreated` hook is built for that moment. A hook is an action that Claude Code runs when a given event occurs. Claude Code 2.1.84 (March 26, 2026) added `TaskCreated`, which fires when a task is created via `TaskCreate`. Victor attaches his board-updating script to the `TaskCreated` event, and it runs on each such creation. The trigger is specifically creation through `TaskCreate`. Claude Code 2.1.89 (April 1, 2026) later documented the `TaskCreated` event and its blocking behavior, which is worth reading before writing the script.